Leila, privacy counsel at a software firm, returns from leave to a folder of approvals her colleagues saved while she was out. She needs to know which ones left the AI rules out of date, and what wording would fix them.

Sweep mode of the policy-monitor skill handles this. The skill is part of the ai-governance-legal plugin in Anthropic's claude-for-legal repository, and Leila runs `/ai-governance-legal:policy-monitor` with no argument. It tells Claude to scan the outputs folder for files since the last sweep and extract the approved practices from each. Claude then diffs those practices against current policy commitments and the use case registry, the list of approved, conditional and never use cases. For each gap, the instructions are to quote the current policy, describe the gap and draft suggested language. Use cases that appear in the outputs but are not yet in the registry get flagged.